`wolfram_alpha` is the tool that the Claude Cookbook Wolfram Alpha recipe (April 3, 2024) offers to Claude through a Python `tools` list. Its definition has a `name`, a `description` and an `input_schema`, the schema for the arguments Claude supplies. That schema is an object with one property, `search_query`, a string marked as required.

```python
tools = [
    {
        "name": "wolfram_alpha",
        "description": "A tool that allows querying the Wolfram Alpha knowledge base. Useful for mathematical calculations, scientific data, and general knowledge questions.",
        "input_schema": {
            "type": "object",
            "properties": {
                "search_query": {
                    "type": "string",
                    "description": "The query to send to the Wolfram Alpha API.",
                }
            },
            "required": ["search_query"],
        },
    }
]
```